Anthropic's Code Modernization Playbook illustrates the effects of technical debt with three industries. Financial services organizations struggle to implement real-time fraud detection on batch-processing systems. Healthcare providers cannot meet interoperability mandates with siloed databases. Retailers face customer data protection requirements that their legacy architectures were never designed to support. The guide presents all three problems as results of that debt.